Imagine an iOS 27 app whose language features are already written against Apple's Foundation Models framework, and whose developer now wants Claude to answer some requests. What that app needs is a version of Claude that satisfies the framework's `LanguageModel` protocol and acts as a server-side model. A Swift package supplies that conformance, and its name is Claude for Foundation Models. It is a beta release, and its APIs might change while the beta lasts.